**I'm auditing our repo for Admin API calls that change who has access. Which method and path pairs should I grep for?**

Search for these, each under `https://api.anthropic.com/v1/organizations`:

```
POST   /invites
POST   /users/{user_id}
DELETE /users/{user_id}
POST   /workspaces/{workspace_id}/members
POST   /workspaces/{workspace_id}/members/{user_id}
DELETE /workspaces/{workspace_id}/members/{user_id}
POST   /api_keys/{api_key_id}/enable
POST   /api_keys/{api_key_id}    with "status": "active"
```

In order, they invite someone, change a member's role, remove a member, add a workspace member, change a workspace member's role, and remove a workspace member. The last two lines are two ways to enable an API key.

A Claude Console organization treats all of them as sensitive actions, so by default they need an access token with the `org:admin` scope. An API key gets a 403 with `api_key_sensitive_actions_disabled` unless an admin has turned on the exception for API keys.